Tomasz can make his panel open in Claude Code and now needs to put something in it, without drawing over panels that are not his.

A Claude Code mod fills a pane (the sidebar or framed region it opened) by handling `ui.render` with the filter `{ component: 'Pane' }`. His pane was opened with `$.ui.open({ id: 'gallery', focus: true, closeOnEscape: true })`, so the JavaScript handler is:

```javascript
on('ui.render', { component: 'Pane' }, async ($, e, next) => {
  if (e.requestId !== 'gallery') return next(e)
  const { Box, Text, Button, Input, Select, Link, Markdown, Code, Raster, Svg } = $.ui.resolve(e)
  return Text({ children: ['Plain text'] })
})
```

The first line passes other panes on with `next(e)`, matching `e.requestId` against the `id` he opened. `$.ui.resolve(e)` supplies the elements, the building blocks of the interface. The element he returns is what the pane draws.